**A Claude Managed Agents session that seems stuck on a tool call**

If an agent run stops progressing and new messages aren't getting through, an unanswered confirmation is one thing to check. Claude Managed Agents holds a paused tool call indefinitely, and when async tools aren't in use, that call blocks new messages. Look on the event stream for a tool-use event whose `evaluated_permission` is `ask`, then answer it by sending `user.tool_confirmation`.